**`sandbox_egress_restricted` on Archive Federation Rule**

`sandbox_egress_restricted` is an error code that the Claude API's Archive Federation Rule endpoint (`POST /v1/organizations/federation_rules/{federation_rule_id}/archive`) can return. It comes with HTTP status 403. The code is the value of `error.details.error_code` in the response body, so a client reads it from that nested field. The endpoint can also return the general HTTP errors that any method of the API can return.